Smart reports in Claude Enterprise, the reports showing how an organization uses Claude, have a limited default audience. Out of the box, only Primary Owners, Owners, Admins, and custom roles with analytics view access can create and view them. Admins and owners can always run reports. Team leads or department heads outside these roles can be given delegated access instead.